Ben has a finished quarterly sales report and a meeting with his boss tomorrow. Claude generated the document in Claude.ai from his CRM data, and Ben has skimmed it twice. He can recite the revenue figure but worries that he will stall when asked why it moved.

A follow-up prompt in the same conversation helps here. After generating a report, Claude can quiz the user on the findings the way a manager would, which checks that the user has absorbed the analysis and understands the overall picture. Ben types:

```
Quiz me on the findings from this report like your manager. In
addition to just the numbers, test me with questions about trends,
what's driving them, and why it matters.
```

Claude then questions him on the figures, the trends, their drivers and their significance.